Context editing, the Claude Platform beta feature that clears selected content from conversation history, is used through the Messages API. Its applicable endpoint is `/v1/messages` with `context_management`. The server-side strategies, tool result clearing and thinking block clearing, are applied before the prompt reaches Claude, and each can be configured independently. Requests need the beta header `context-management-2025-06-27`.